**Jared Sires on becoming a go-to-market product manager**

Jared Sires reflected on his career change in an Anthropic article dated June 5, 2026. "If you told me I was going to be a go-to-market product manager at Anthropic a year ago, I would be pretty surprised," he said. "I never had the technical chops to be in these conversations." He said that Claude let him design and build things that improved his own day-to-day workflows and also those of his broader team, and that he had space to work more creatively and strategically.